**How should an agent loop store Claude Fable 5.1's replies?**

A developer building a multi-turn loop on the Claude API has to decide what to send back on the next request. For Claude Fable 5.1, send the model's earlier replies untouched: keep the thinking blocks alongside the rest of the content, and make no changes to turns already in the history. New material is added after what is there. Editing an earlier turn invalidates the thinking blocks that follow it, so rewriting or pruning past messages is the habit to avoid. The name for this discipline is keeping the conversation history append-only.